**Q: First time writing a test scenario for a repair agent on the Claude API. I planted a bug in the checkout code. What should the prompt actually say?**

State the symptom the way a user would plausibly report it, and stop there. For example: "Customers say the discount disappears when they change the quantity in their cart." Leave out the file that you edited, the failing test's name and the log line that exposes the fault, even though you know all three. The agent should fetch those itself, because finding them is the work that the case is meant to measure. Including them turns a diagnosis task into a test of reading a hint.